**Q: Our marketing team keeps asking whether our brand shows up in AI assistants. I heard JAKALA built something for that. What is it?**

The product is JHorizon, a proprietary offering from JAKALA, the Milan-based data and AI company. JHorizon measures how visible a client's brand is inside generative AI engines and produces a Findability Index, which clients use as a recurring KPI (key performance indicator).

Anthropic's case study on JAKALA presents JHorizon as one of two proprietary products on the company's Claude-based stack. The case study also gives the background: generative AI engines were displacing traditional search as the way customers find brands, and JAKALA's clients had no established way to measure their visibility there.